The package is installed, the key is saved, and Priyanka is looking at an empty file. She is a data journalist who wants a script that passes interview notes to Claude, and every snippet she has saved uses a variable named `client` without showing where it comes from.

In the Anthropic TypeScript SDK for the Claude API, the client is the object that requests are sent through. Creating it takes two lines: import `Anthropic` from the `@anthropic-ai/sdk` package, then construct an instance.

```typescript
import Anthropic from "@anthropic-ai/sdk";

const client = new Anthropic();
```

With those lines at the top of the file, `client` exists and Priyanka can call `client.messages.create` with a model, a token limit and her messages. Her API key from platform.claude.com isn't written in this code; it belongs in an environment file such as `.env.local`.